Writing a handover note for a colleague who will launch their grant-proposal drafting tool, a nonprofit software developer gets stuck on one line: after the first button, a dialog appears with a button of exactly the same name. Is it a duplicate to dismiss, or the real step?

It is the real step. The tool lets nonprofits link their organizations through Linked billing, a beta feature of Claude Platform OAuth, and the developer's organization has invoiced billing: Anthropic invoices it for API usage, and it doesn't buy prepaid credits. In the Claude Console, an Admin publishes in two clicks:

1. Click **Publish app**.
2. Click **Publish app** again in the dialog box.

Anthropic doesn't review the app, so it is live right after the second click. Client authentication has to be set up beforehand.